**Q:** Nobody else touches my account on this box, so why does resuming in Claude Desktop over SSH fail with "The host says that another user owns or can change that session's file"? Looks like a false alarm to me.

**A:** It doesn't take another person to trigger this. The error is about the owner and mode (permissions) of the session file under `~/.claude/projects` on the SSH host. One way to get there is running `sudo claude`, which wrote the file as root, so another user, root, owns it. Another example is a file whose mode is `0664`. Find the session's file under `~/.claude/projects` on the host and check both its owner and its mode.